**Exit codes of injected commands in Claude Code skills**

Dynamic context injection lets a Claude Code skill run shell commands, written as `` !`<command>` ``, and place their output in the prompt before Claude sees it. Because the commands run first, their success determines whether the skill loads at all. A single failed command aborts the entire invocation with `Shell command failed for pattern "..."`, followed by the command's output, and Claude never gets the skill content for that invocation.

What counts as failure depends on the exit code and the shell. Under the default `bash` shell the rule is strict: zero is success and every other code is failure. The sole exception covers search and comparison commands. When one of them exits with 1, Claude Code accepts that as an ordinary result and injects the output. The exception stops at 1, so an exit code of 2 or above aborts the skill even for those commands.

The list of excepted commands isn't the same in every shell. A skill that sets `shell: powershell` in its frontmatter, running with the PowerShell tool enabled, uses a different set from `bash`. That set includes `grep` and `git diff` and leaves out `find` and `diff`.

Other commands sometimes exit non-zero by design. A check script that returns 1 whenever it finds problems is a typical case. With the default `bash` shell, append `|| true` to such a command so that its expected status doesn't abort the skill:

```markdown
- Check results: !`${CLAUDE_SKILL_DIR}/check.sh || true`
```